**We push about 10M input and 2M output tokens a day through Claude Fable 5.1. What happens to that bill on Claude Fable 5.2?**

With the same token counts it falls from $200 to $160 a day, before caching. Rates per million tokens (MTok):

| | Claude Fable 5.1 | Claude Fable 5.2 |
|---|---|---|
| Input / output | $10 / $50 | $8 / $40 |
| Batch input / output | $5 / $25 | $4 / $20 |
| Cache read | $0.25 | $0.20 |

At batch rates the same volume goes from $100 to $80. The cache read price is 0.025x the input price on these two models, and other models price cache reads differently. Writing to the cache on Claude Fable 5.2 costs $10/MTok for a 5-minute entry and $16/MTok for a 1-hour entry.